Volunteers at a community radio station all log in to the same studio computer. One of them runs a Java tool there that has Claude draft show notes, launched by a script containing `-Danthropic.apiKey=` followed by the key.

That flag puts the secret on the command line, which other users of the computer might be able to read. For the Anthropic Java SDK, a credential set outside code belongs in its environment variable: `ANTHROPIC_API_KEY` for an API key, or `ANTHROPIC_AUTH_TOKEN` for an access token. `AnthropicOkHttpClient.fromEnv()` picks up either one.

Setting the variable is only half of the change. A system property wins over its matching environment variable, so while `-Danthropic.apiKey` remains in the script, the SDK goes on using that value and ignores `ANTHROPIC_API_KEY`. The flag has to be removed from the launch command.